An ID token from `auth.claude.com` can go through with its signature unverified if your app overrides the token request of its authentication library, and NextAuth.js v4 behaves this way. The callback's `state` and `iss` go unchecked in that setup too. These are the Step 2 and Step 4 checks of Sign in with Claude, which is in beta, so an app that customizes the token request in NextAuth.js v4 must carry them out itself.